**Reasoning carryover to Claude Sonnet 5.6**

When a conversation moves to Claude Sonnet 5.6 from another model, earlier reasoning carries over only from three groups: Claude Sonnet 5.5 or earlier, Claude Opus 5.5 or earlier, and Claude Haiku 5.5 or earlier. That reasoning lives in the thinking blocks of the conversation history. Blocks from a model outside those groups can't be read by Claude Sonnet 5.6, so the Messages API drops them without billing for them. The application keeps sending the full history in both cases.